**Q: Featurebase plugin for Claude: what's actually in it, and what address does it talk to?**

One item appears under "What's included" on the Featurebase plugin's listing in the Claude marketplace. That item is a connector, the component that links Claude to an outside service, and it shares the plugin's name, Featurebase. The address it connects to is `mcp.featurebase.app`. According to the listing, the plugin is meant to connect Claude to Featurebase for customer support, feedback, CRM, tickets and help center workflows, and the Featurebase connector is the only component the listing shows for it.